**Bundles and Bundle targets in the Claude Tag API**

The Claude Tag API is a beta API that only Claude Enterprise organizations can use. Its beta header is `experimental-claude-tag-2026-10-21`. Two of its objects are easy to confuse: the Bundle and the Bundle target.

A Bundle object, `beta_claude_tag_bundle` on `beta/organization/claude_tag/bundles`, carries three descriptive pieces of data: a name, a description, and instructions. The access that the Bundle grants is not part of this object, so reading it won't tell you what the Bundle can reach.

A Bundle target, `beta_claude_tag_bundle_target` on `beta/organization/claude_tag/bundles/targets`, is the record of an attachment. Each target pairs exactly one Bundle with exactly one Slack channel or one Slack workspace. A Bundle attached to three channels therefore has three targets.

Every target has an ID of its own. That ID is opaque, and it is never the ID of the Slack channel or workspace. It is also stable: a given Bundle paired with a given channel or workspace always produces the same target ID, including after a detach followed by a new attach.

The target does not contain the ID of its Bundle. Any request for a target must supply the target ID and the Bundle ID together. In the Python SDK, the target ID is the positional argument and the Bundle ID is the `bundle_id` keyword:

```python
client = anthropic.Anthropic()

target = client.beta.organization.claude_tag.bundles.targets.retrieve(
    "btgt_011CZkZpBv9yQd6wKhAr8MnU1CZkZwPd5fSj8tMxUr3ZcH",
    bundle_id="capp_011CZkZjLP1cWxj5EtMmdgbq",
)

print(target.type)
```

An application that saves target IDs for later use should save the matching Bundle ID in the same record, since the target object can't supply it afterward.